**I'm new to the Claude API. I wrote "keep the formatting consistent" in my prompt, but I want something more dependable. What should I write instead?**

Spell out the format itself. Define precisely what the output should look like, using JSON, XML or a custom template of your own, so that Claude follows every formatting element you require. For a sales report, the prompt could include a skeleton like this:

```text
Structure the report like this:

<report>
    <summary>
        <metric name="total_revenue">$0.00</metric>
        <metric name="units_sold">0</metric>
    </summary>
</report>
```

With JSON, the equivalent is naming each key and saying what belongs in it. One exception applies: if you need JSON that follows a schema, use Claude Platform's structured outputs feature, unless your case calls for more flexibility than a schema allows.